# Worked example: a research agent under threshold compaction

A developer runs an unattended research agent on the Claude API and chooses compaction at a token threshold, a beta feature that summarizes older turns once input tokens reach a trigger. The agent uses a Claude model with preserved thinking.

**Setup.** The only new code is one parameter on the requests that the agent already sends. The developer sets the trigger, and from then on the API determines when compaction occurs.

**Reaching the trigger.** Search results accumulate until a request's input tokens hit the trigger. Claude writes the summary during that very request. Threshold compaction cannot be moved to the background, which is acceptable here because nobody is waiting. An application that must keep working during summarization would use compaction on demand, whose request can run alongside other work.

**The next request.** The agent appends the response as usual and deletes nothing. The API drops the content ahead of the compaction block, the block that holds the summary.

**A new requirement.** The developer now wants the last two turns preserved verbatim, so the agent pauses after compaction and reinserts them. Their thinking does not carry over. The developer can strip it in code or set `prefix_mismatch_behavior: "drop_block"` so that the API drops it.

**A different requirement.** Suppose the developer concludes that old search output needs no summary and should simply disappear by rule. That is the job of context editing, which clears old tool results or old thinking blocks instead of condensing them.